An invalid sample input on a Claude API tool can end in one of two ways. Usually the request fails with a 400 error, as would be expected for `{"location": "Tokyo, Japan", "unit": "kelvin"}` when the `unit` enum allows only `celsius` and `fahrenheit`. Sometimes the API skips its check, for example when the schema contains a `pattern`, and Claude sees the faulty sample. Since the second outcome raises no error, developers should test every entry of `input_examples` against the tool's `input_schema` themselves.